Text color shows what kind of value a cell holds in an initiation report's XLS financial model: blue marks a hardcoded input, black marks a formula, and green marks a link to another sheet. Borders, shading, and clearly written section headers and labels complete the formatting requirements. These rules belong to the Quality Control Checklist for Initiation Reports, an asset of the initiating-coverage skill in the equity-research plugin of the anthropics/financial-services GitHub repository.